**Fable and Mythos models and earlier-turn thinking**

Claude Fable 5, Claude Fable 5.1, Claude Fable 5.2, Claude Mythos 5, Claude Mythos 5.1, Claude Mythos 5.2 and Mythos Preview keep thinking blocks from previous turns by default. For prompt caching on the Claude API, this means that a regular user message, as opposed to a tool result, can be appended with thinking enabled and the messages cache (the tier that covers conversation history) stays valid. Turning thinking on or off between requests is another matter: it invalidates the messages cache on these models as on all others.